On a five-person mobile team, each developer keeps a private set of notes for the coding agent. The notes disagree, and the lead, Tomás, cannot tell which instructions produced a given change.

The fix recommended in Anthropic's AI-native SDLC playbook is to commit CLAUDE.md, the context file Claude reads at the start of every session, to git at the root of the repository. Everyone then works from a single version, and an edit to the file goes through review the same way a code change does.

The playbook also treats this as a governance benefit. Because the file is under version control, the instructions the agent follows can be reviewed and audited. Git history records every change to them, and code owners approve those changes during PR review. Tomás can see who altered a convention and when.